**Briefing for the Deal Team: Tracking and Escalation in dd-checklist**

**Subject.** This briefing covers how the dd-checklist skill, in the private-equity plugin of Anthropic's anthropics/financial-services repository, has Claude follow due diligence items once the checklist exists.

**The tracker.** Each item is recorded under six columns: Item, Workstream, Priority, Status, Owner and Notes. Six status values are available, in the sequence Not Started → Requested → Received → In Review → Complete → Red Flag.

**The red flag list.** Claude is told to maintain a running list of red flags discovered during diligence. An entry states what was found and which workstream it came from. It rates severity as deal-breaker, significant or manageable. It also records the mitigant or path to resolution and the impact on valuation or deal terms.

**Standing instructions.** Four notes accompany the workflow:

- P0 is a value in the Priority column, and P0 items that are gating to the LOI (letter of intent) or to close are to be prioritized.
- Items on which the seller is slow to respond should be flagged, because the delay may indicate issues.
- The contents of the data room, where deal documents are shared, should be cross-referenced against the checklist to identify gaps.
- The checklist is a living document, to be updated as diligence progresses.

**Sign-off.** The repository's README states that its agents do not make investment recommendations and that every output is staged for human sign-off.